**Q: Key is definitely present in the request, still 401 from the Claude API. Will it clear up if I wait and resend?**

No. A 401 `authentication_error` is not retryable, and having a key in the request doesn't make it a usable key. Three conditions of the key itself produce this response:

- Its format is invalid.
- It has been revoked.
- It has been deleted.

Resending the same value changes none of these. Check first that the string your process sends is the complete key in its proper format, then find out whether the key was revoked or deleted. Once you have a working key, set it in `ANTHROPIC_API_KEY`, or run `ant auth login` and create the SDK client with no arguments. Have your code surface the 401 right away instead of looping on it.